A Go developer planning to use Claude Managed Agents (beta) first needs to know whether the target platform supports it. After that come the coding questions: how to create a persistent agent, start a session, stream events, and handle tool confirmations. The platform question falls under deployment constraints, and the four coding tasks fall under language-specific Managed Agents docs. Claude gets both from the open-source Agent Skill called `claude-api`.